**Q: Checking my understanding: if a peer has already reported a quarter that my company hasn't, the S&P Global earnings preview skill still counts that newer quarter in the peer's LTM P/E?**

Correct. Under the P/E Currency Rule of the earnings-preview-single skill in the S&P Global plugin (anthropics/financial-services repository), each company's LTM (Last Twelve Months) P/E uses that company's own most recent 4 reported quarters from `peer-eps.csv`. A fixed calendar window applied to all companies is not allowed. In the skill's example, a peer that has already reported Q4 2025 includes Q4 2025 in its LTM EPS even though the subject company has only reported through Q3 2025. Claude checks the latest reported period for each company, and the appendix notes which 4 quarters were used for each P/E calculation.